# Troubleshooting: a feature seems to be missing from the Claude Code VS Code extension

**Claude cannot say why a build failed unless the output is pasted.** Looking up integrated terminal commands and open files from the chat panel requires extension version 2.1.339 or later. Once the lookup works, remember that terminal output can hold secrets or the contents of files kept from Claude, and that the extension's masking of likely secrets can miss some.

**`Cmd+F` or `Ctrl+F` does not search the conversation.** Click inside the chat panel first, then press `Cmd+F` on Mac or `Ctrl+F` on Windows and Linux. When the chat panel is in the sidebar, search also needs the **New Look** setting and extension version 2.1.339 or later.

**A flowchart appears as code.** Claude can write diagrams in Mermaid, a text format for diagrams. The extension draws them only when **New Look** is on and the extension is at version 2.1.334 or later.

**No context indicator shows in the prompt box.** This indicator reports how much of the context window is used, and by default it appears only after usage passes half. The conversation compacts automatically when it needs room, and typing `/compact` compacts it sooner.

**The model picker has no Ultracode switch.** **Ultracode** has Claude plan a multi-agent workflow for each substantive task in the current session. The picker offers the switch only when the selected model supports it, and the feature requires dynamic workflows.